Claude Code on WSL can return slow or incomplete search results. The cause is disk read performance: working across file systems on WSL, such as keeping a project on the Windows filesystem under `/mnt/c/` instead of the Linux filesystem under `/home/`, carries read penalties. Those penalties may leave a search with fewer matches than you expected.